The decision framework in Anthropic's "Building Effective AI Agents" guide is a method for selecting an AI agent architecture. It advises matching architectural complexity to business value rather than choosing on the basis of technical sophistication. Before looking at specific patterns, an enterprise team answers four questions: what level of control it needs, how complex its problem domain is, what its resource constraints are, and whether it needs deep domain expertise.